A background shell job in Claude Code is a command started with `claude --bg --exec` or with the `!` prefix in the dispatch input of agent view. It runs as a PTY-backed job. In agent view, the research-preview screen opened by `claude agents`, the job gets a row whose status is the most recent line of output. The command runs in place of Claude, which means that no model is invoked and the output isn't sent to any session.